`MessageCreateParams` names two types in the `anthropic` crate, the Claude API's beta Rust SDK: one in `anthropic::types::messages` and one in `anthropic::types::beta::messages`. Most types in the beta module start with `Beta`, and this one is an exception, so the import path alone decides which is in scope. Calls to `client.beta().messages()` need the beta version, with messages built by `BetaMessageParam`.

```rust
use anthropic::types::beta::messages::{BetaFallbacksParam, BetaMessageParam, MessageCreateParams};

let params = MessageCreateParams::new("claude-opus-5-6", [BetaMessageParam::user("Hello")], 16000);
```